For reference material on @Claude's agent scopes, identity profiles, presets, connections, rules, GitHub repos, custom instructions and agents themselves, the claude-tag-troubleshoot plugin provides a dedicated skill. The inheritance table and best practices are part of the same material. In Anthropic's anthropics/claude-tag-plugins repository this skill is called `config-guide`, and it sits alongside the plugin's diagnostic skill, `debug-plugins`.